**Request to an identity team: an application for self-hosted Claude Managed Agents sign-in**

Hello,

We run a self-hosted Claude Managed Agents server, and we want developers to use the `ant` CLI against it under their own identities. The setup has four steps, and the first needs your help: registering an application in our OpenID Connect (OIDC) identity provider. After that, we add the application to the issuer entry, the part of the server's settings file that describes the provider. Each developer handles the last two steps, logging in and pointing `ant` at the server.

Please register it as follows:

- **Type:** native ("public") application
- **Client secret:** none
- **Grant:** authorization code with PKCE

The redirect URI is normally `http://127.0.0.1/callback`, but two cases differ. Tell us which one applies, because developers must add a matching flag to `cma-server-admin login`:

- On Microsoft Entra ID, register `http://localhost/callback`. Developers will add `-listen localhost:0`.
- If the provider requires the port in the redirect URI, register one with a fixed port, for example `http://127.0.0.1:8123/callback`. For that example, developers will add `-listen 127.0.0.1:8123`.

Send us the client ID, along with the scopes that produce a token whose `aud` claim is `api://cma-server`, the value in our `audiences` list.

You will also see console sign-ins on this application. The console on our server signs people in through the one registered for terminal login, so we are not asking for a second application. The console still has its own sign-in setup to complete, which we will take up after terminal login works.

Thank you,
Platform engineering